A grant writer at a watershed alliance kept a long document of formatting rules and a sample report, and pasted both into Claude every time a funder report was due. New colleagues didn't know the document existed.

Claude skills suit this job. A skill is a package of instructions and reference files that teaches Claude how an organization does a specific task, such as "draft a grant report in our format." Her formatting rules would become the skill's instructions and the sample report one of its reference files. On Claude Team and Enterprise plans, Owners decide who can create, share and publish skills. Before she builds one and passes it to colleagues, she should check with an Owner that she is allowed to create skills and to share them.